`api_key_scope_missing` and `organization_level_scoped_api_key_required` are two HTTP 403 error codes about credentials that the beta Create Bundle endpoint of the Claude Tag API can return. The first means that the API key lacks the scope that the request needs: `read:claude_tag` for a read, or `write:claude_tag` for a change. The second means that the credential is not a scoped API key bound at the organization level.